In Claude Platform's Rate Limits API, part of the Admin API, the field `group.type` on a rate limit group decides which limiter types a workspace override can set. A limiter type is the quantity being capped.

- `model_group`: `requests_per_minute`, `input_tokens_per_minute`, `output_tokens_per_minute`, `input_tokens_per_minute_cache_aware`, `tokens_per_minute`, and `tokens_per_day`
- `web_search`: only `tool_uses_per_second`
- `batch`: only `requests_per_minute`

These names go in the `type` field of each `{type, value}` entry in the `limits` array sent to the Set Workspace Rate Limits endpoint. That endpoint is not available on Claude Platform on AWS.